**A kitchen timer for a code-cleanup agent**

Every forty-five seconds, a homemade timer in a code-refactoring tool pokes the Claude agent for a status line. The developer finds that it fires during one slow test run, when nothing new has happened, yet misses a fast burst of file edits that passed without comment.

Anthropic's thinking example "Reminding a quiet agent to send progress updates" uses a different trigger: a count of silent tool-calling steps, meaning steps in which the agent called a tool and said nothing. The measure is how many such steps have gone by.

In the refactoring tool's loop on the Claude API, the developer replaces the clock with a counter that rises on each silent tool-calling step. Based on that count, the application sends a turn-scoped system message that asks Claude for an update.